**`"<name>" is Anthropic-hosted and doesn't support local OAuth`**

Claude Code displays this message in the `/mcp` panel or when you run `claude mcp login`. It means you started a sign-in for a Model Context Protocol (MCP) server whose URL points at an Anthropic-hosted connector host that authenticates through a third-party identity provider. Such hosts include `microsoft365.mcp.claude.com`, `gmail.mcp.claude.com`, and `gcal.mcp.claude.com`. For a server named `gmail`, the full text is:

```text
"gmail" is Anthropic-hosted and doesn't support local OAuth. Connect it via Settings → Connectors on claude.ai (requires `claude auth login`), then it'll be available here automatically.
```